**Q: Our `.mcp.json` has `"type": "streamable-http"` and loads fine. I'm moving that MCP server into code with the Claude Agent SDK, so I assume I copy the value over unchanged?**

Change it to `"http"`. The spelling `"streamable-http"` is an alias for `"http"` that `.mcp.json` and other JSON config files accept, which explains why your file works. The SDKs' `McpHttpServerConfig` type, however, declares only `"http"`, so that is the value for servers passed in code. In TypeScript:

```typescript
mcpServers: {
  "secure-api": {
    type: "http",
    url: "https://api.example.com/mcp"
  }
}
```

Both spellings name the same streamable HTTP transport, so the connection method stays as it was. A JSON config file can carry either value.